Annotating `ctx`, `name`, and `input` on an overridden `execute` takes imports from two modules in Anthropic's TypeScript SDK. This applies to a driver subclass for the beta browser toolset, whose method begins:

```typescript
protected override async execute(
  ctx: BetaToolsetCallContext,
  name: BetaBrowserMemberName,
  input: BetaBrowserMemberInput
)
```

The types for the second and third arguments share a path, `@anthropic-ai/sdk/resources/beta`. The first argument, the call context, gets `BetaToolsetCallContext` from `@anthropic-ai/sdk/helpers/beta/toolsets`.